**`estimated_cache_write_usd` and `pricing` in Claude Code PreModelSwitch input**

`estimated_cache_write_usd` is a number given to PreModelSwitch hooks, which Claude Code v2.1.251 or later runs before a requested model switch. It estimates, in US dollars, the cost of writing `context_tokens` (the tokens the next request re-sends) to the new model's prompt cache at the rate for `cache_ttl` (the cache lifetime). The next response is excluded. Treat it as an estimate, since the server may not need to re-cache the whole context. `pricing` names the rate used:

- `"configured"`: the organization's own rates, when it has configured them
- `"catalog"`: list price
- `"default"`: an assumed rate, when the new model has no known price